**One command to push my Claude agent files to the API?**

*I keep my Managed Agents definitions as files in a repo. Is there anything that takes those files and makes the API match them?*

Yes: `ant apply`, part of Anthropic's `ant` CLI, and it is the recommended way to define Managed Agents resources. It prints a plan, then creates or updates only the resources that differ.

```sh
ant apply agents/summarizer.md environments/cloud.yaml
```

Each resource's ID gets written to `claude-lock.json`. Commit that file, because the next run uses it to update the same resources rather than create duplicates. You need `ant` 2.18.0 or later, since earlier versions can refuse to apply some agents and deployments.